**Does the IP allowlist restrict my cloud agents too?**

*With IP allowlisting on, I figured I could loosen my agent's networking and store a Claude API key in its vault, since the allowlist would contain it. Which IP do I add for the cloud session?*

There is none to add. IP allowlisting (beta, and for Claude Managed Agents only on the first-party Claude API) covers your requests, not the agents. A session in a cloud environment has no address to list, even when a scheduled deployment starts it.

You still need to limit the network: set the environment's `networking.type` to `limited` with only the hosts the agent needs. The allowlist should not be trusted to contain an agent holding a Claude API key or Claude API access token. Keep both away from the agent, even in a vault.